Wen is finishing a Windows bot for a volunteer group's weekly Zoom calls. The bot should announce itself when it arrives, and Wen is unsure at which moment in the program to set up messaging and say hello.

The complete integration example for chat in the Zoom plugin's Windows Meeting SDK material, in Anthropic's knowledge-work-plugins repository, waits until the app is in the meeting. The meeting status callback, `onMeetingStatusChanged(MeetingStatus status, int iResult)`, checks for `MEETING_STATUS_INMEETING` and only then calls `onInMeeting`. That function runs the example's `initializeChat`, which gets the chat controller and registers the event listener, and then `sendMessageToAll`, which posts a greeting to all participants.

```cpp
void onInMeeting(IMeetingService* meetingService) {
    initializeChat(meetingService);
    sendMessageToAll(L"Hello everyone! Bot has joined the meeting.");
}

void MeetingServiceEventListener::onMeetingStatusChanged(
    MeetingStatus status,
    int iResult
) {
    if (status == MEETING_STATUS_INMEETING) {
        onInMeeting(g_meetingService);
    }
}
```